**Redaction's effect on negated and presence rules**

Redaction in Claude Code's self-hosted Agent Proxy shows Anthropic's request check the value `redacted-by-agent-proxy` for each listed header or query parameter. Two kinds of Claude Tag bundle rule respond differently. A rule written with `!=` or another negated test matches every request that has the redacted header or parameter. A rule that tests only whether the header or parameter exists behaves as it did before redaction.